The execution step in the crm-autopilot skill's cleanup example, part of Anthropic's Small Business plugin, logs an Apr 18 email in HubSpot as an email activity and an Apr 20 calendar meeting as a call activity with attendees Sarah, Ben and the newly created Maria. A report follows. It lists each change written, states that the close date was left unchanged at the user's request, notes that the stage was only flagged, and ends with `[HubSpot: Acme Q2 Expansion]`.